A crop-monitoring startup summarizes field sensor reports with Claude. Its engineer wants the workspace protected by a key that the company controls, but attaching the key in the Claude Console is refused:

```text
CMEK keys can only be attached to workspaces in this organization that have inference data retention enabled.
```

The engineer starts rereading the key's permissions, which is the wrong place to look. The message appears because the organization uses legacy zero data retention (Legacy ZDR). A customer-managed encryption key (CMEK) on Claude Platform needs a workspace that retains data, and this workspace doesn't retain it yet.

The order of steps matters. First, switch the workspace to **Standard data retention**. After that, attach the key.